"If we put basic protections on our agents this year, will we have to tear them out when the company grows?" A finance director asks this before approving a security budget for his firm's first AI agents.

Anthropic's guide "Zero Trust for AI Agents" answers no. It presents its principles across three capability tiers: Foundation, the minimum viable security; Enterprise, the standard practices that most organizations with significant deployments should target; and Advanced, which is aspirational for most but the baseline for high-risk or stringently regulated deployments.

Each tier builds on the one before it. Advancing from Foundation to Enterprise therefore means strengthening existing controls rather than replacing them. Agent identity shows the pattern: Foundation gives each agent instance a unique cryptographic identifier, Enterprise adds certificate-based authentication with full lifecycle management, and Advanced moves to hardware-backed identity with attestation.